**Q: The port has leftover `BUG(port)`, `TODO(port)` and `PERF(port)` markers all over it. When does the Claude Code Migration Kit clean those up?**

They are deferred until after the Step 6 done-gate, the explicit check that closes behavior matching between the new code and the old. Once that gate is passed, `prompts/06-post-parity.md` burns down all three kinds of marker. The fixes are not bundled together: each one is made as its own flagged change. Each also has to be proved by a parity re-run, meaning that the parity check against the old code is run again for that fix.